An agent built on the Claude API might send a long product manual, many tool schemas and images larger than the task needs. A cost review works out what fraction of input spend those three categories take, counting only what could be taken out of the request or put off until later. That fraction caps what cleaning up the input can save, and it is known as the input-hygiene ceiling.